**A Claude request that ran fine last week now fails. It references a file my Go code uploaded with an expiry. Can I revive the file by extending its time?**

Check the file's expiry first, because a Claude API message that references an expired Files API file fails. Extending it is not an option: the lifetime you set at upload with `ExpiresInSeconds` in `anthropic.FileUploadParams` can't be changed afterward, whether or not it has run out. To get the request working, upload the file again with `client.Files.Upload` and reference the new ID. Pick a value long enough this time; the allowed range is 3,600 seconds (1 hour) to 7,776,000 seconds (90 days), counted from the upload.